**Delete External Storage (Claude API)**

Delete External Storage is the Claude API's beta Organization endpoint for deleting External Storage, a bucket registered from the organization's own cloud account.

```
DELETE /v1/organizations/external_storage/{external_storage_id}
```

Storage is deleted at once when it is pending configuration, available, or active but never attached. The exception is storage that an Enterprise Frontier Safeguards workspace policy lists. Other storage gets a 400 response that says what to do next.